The code edits are finished on a wedding-seating planner that uses Claude, and only `pyproject.toml` and the lockfile still describe the old setup. Three dependency changes complete a move to the `anthropic` Python SDK 1.x.

First, the `anthropic` requirement moves to 1.x, written in whatever pin style the project already uses, and the lockfile is regenerated. Running `pip index versions anthropic` beforehand confirms that a 1.x release is published and shows the newest one.

Second, `httpx2>=2.0` is added if the planner's code imports `httpx2`, the fork of `httpx` that the SDK now uses for HTTP.

Third, `httpx-aiohttp` is dropped from the manifest and from the environment:

```bash
pip uninstall httpx-aiohttp
```

With 1.x installed, this command verifies the result:

```bash
python -c "import anthropic, httpx2; print(anthropic.__version__)"
```